**Decision guide: which Claude API cost lever fits your spend?**

The Claude Cookbook guide on cost optimization (August 9, 2026) describes several ways to lower Claude API spend. The questions below follow its order, and each one points to a lever.

**Do later turns resend tokens that the model has already processed?** Use prompt caching. It reuses those tokens on subsequent turns so that they are not reprocessed.

**Are you loading context into the prompt up front?** Apply input token management, which means letting the model discover the context it needs through tools.

**Does cost climb as an agent takes more turns?** Work on agent-loop efficiency, whose aim is to stop multi-turn context from compounding.

**Is the model generating more than the task needs?** Turn to output token management and give the model tighter constraints on what it generates.

**Can the work wait, with no user expecting an immediate reply?** Send it to the Batch API, which defers non-interactive workloads to an asynchronous queue. The cookbook's notebook, using its August 9, 2026 price snapshot, calculates batch requests at 0.5 times the standard cost. An interactive chat turn does not fit this lever.

**Have you already worked through all of the above?** Only then take up model selection and effort, looking for the least expensive tier that still passes your quality bar. This lever is the simplest to use, yet it directly caps your product's intelligence, which is why the checklist holds it until the end.